`max_list_cost.amount` holds the cap of a session budget in Claude Managed Agents (beta), expressed in cents. An amount of `"500"` means $5, and `"25000"` means $250.00, not $25,000. The cap applies to the session's spend, and what dynamic workflow runs spend counts toward it. A dynamic workflow run is work that the session's agent spreads over many agents. The budget has to be set when the session is created, because one can't be added to an existing session.